**A teammate told me Anthropic's dev container feature for Claude Code is MIT-licensed. Is that right, and where would I check the terms?**

Your teammate is right about the repository. The anthropics/devcontainer-features project on GitHub is licensed under the MIT License. This is the project containing Dev Container Features, including the one in `src/claude-code` that installs the Claude Code CLI. For the details, the project's README directs readers to the LICENSE file. The README's statement is about the anthropics/devcontainer-features project: "This project is licensed under the MIT License - see the LICENSE file for details."